**Printing the available commands when an Agent SDK session starts**

To print the commands a Claude Agent SDK session offers, iterate over the messages from `query()` and pick out the system message whose subtype is `init`. In Python, an `isinstance` check against `SystemMessage` identifies it, and the list sits in the message's `data` under the key `"slash_commands"`. The TypeScript equivalent checks `message.type === "system" && message.subtype === "init"` and logs `message.slash_commands`.

```python
import asyncio
from claude_agent_sdk import query, ClaudeAgentOptions, SystemMessage


async def main():
    async for message in query(prompt="Hello Claude", options=ClaudeAgentOptions(max_turns=1)):
        if isinstance(message, SystemMessage) and message.subtype == "init":
            print(message.data["slash_commands"])


asyncio.run(main())
```